**Q: Target diligence with DrugBank in Claude: what do I get?**

For a given target, the DrugBank plugin for Claude lets you see every drug that hits it. Alongside each drug, you get its action type and its phase, plus safety liabilities such as adverse effects and interactions. DrugBank's Claude marketplace listing names this use "target diligence." The data comes from DrugBank's Biopharma OS, which requires an active account, and the querying is read-only, with the `run_query` tool returning structured results.